**Decision guide: acting on the output of recalc.py in the xlsx skill**

`recalc.py` is the script in Anthropic's xlsx skill that has LibreOffice compute a workbook's formulas and returns a JSON report. The skill's instructions to Claude depend on what that report contains.

**The JSON has an `error` key instead of a `status`.** Nothing was recalculated. This is the only outcome that exits non-zero.

**The `status` is `errors_found`.** The exit code is still 0, so a clean exit must never be read as a clean workbook. Claude is to fix the cells named in `error_summary` and rerun, and not to ship while the status persists. That summary lists up to 100 cells per error type, with `locations_truncated` counting those withheld, so `total_errors` is the number to rely on.

**An error seems to predate the work.** Introduced and inherited errors look identical, so proof is required: load the original with `data_only=True` and inspect the cell.

**The `not_computed` list has entries, even on `success`.** These are formulas LibreOffice cannot evaluate, either functions it lacks (`_xlfn.XLOOKUP`, `_xlfn.LET`) or links to another workbook. They keep what they held, which after an `openpyxl` save is nothing until Excel opens the file. The formulas stay, and the original read with `data_only=True` supplies their numbers sooner.

**A sound formula shows `#NAME?` because it depends on a listed formula, directly or not.** This is the one exception to the zero-errors rule. Claude is to leave the formula and tell the user.

**A cell tests a listed formula, as `IFERROR(B1,0)` does.** It receives LibreOffice's fallback. A kept value may also be stale, and the skill tells Claude to say so.